Google Cloud KMS can hold the key for customer-managed encryption keys (CMEK), with which Anthropic encrypts certain data at rest using a key that the customer creates and controls. Its CMEK setup applies to three products: Claude Platform, Claude Enterprise, and Claude Models on Google Cloud (Anthropic managed). For that third product, Google Cloud KMS keys are the kind used, while the AWS KMS and Azure Key Vault setups are for the first two.